A logistics company runs a Claude Agent SDK job every fifteen minutes, authenticated with an API key. Each run is brief and starts with the same system prompt and context, yet the developer sees almost no cache reads at the start of any run.

The cause is the default lifetime of prompt cache entries. For your own turns, entries last 5 minutes when you authenticate with an API key or run on Amazon Bedrock, Google Cloud's Agent Platform, Microsoft Foundry, or Claude Platform on AWS. With fifteen-minute gaps, the cache expires between sessions, and every new session pays full input price for the shared content.

Setting the `ENABLE_PROMPT_CACHING_1H` environment variable requests a 1-hour lifetime on cache writes, long enough to bridge those gaps. Such writes are billed at a higher rate than 5-minute writes, so the change trades write cost for more cache reads.